# `/copy` and `/export` over SSH or tmux in Claude Code

`/copy` puts Claude's last response on your clipboard, and `/export` writes the whole Claude Code conversation to a file. Both commands entirely sidestep a problem seen over SSH or in tmux, where copy/paste and scrolling can break because Claude Code's terminal UI captures mouse events. If you would rather select text with the mouse, hold Shift while selecting to bypass the capture, or configure tmux to pass mouse events through.